Working out statutory interest, interest for delay, a limitation period or the end of a civil or procedural deadline is done in the Lawtern plugin for Claude with Lawtern calculators. The deadline calculations also cover situations involving e-Doręczenia, PUE ZUS and the information portal. These calculations belong to the skill called terminy. Lawtern, a plugin for Polish and EU law, says in its listing that results are information and not legal advice.